More than 30 seconds is how long `rm -rf build` stayed held in a live Claude Code test, where the files survived Cancel and were deleted after Proceed. The same testing saw `git clean -fdx` held and `git reset --hard` list two changed files, while force pushes and migrations went only through the command classifier. All of this came before the review fixes, which were tested with Node against a stand-in for Claude Code (classifier, measuring step and hold queue) and had not been re-run live. That is the testing record in the README of the Blast Radius mod.